Getting Claude Code installed and writing an initial prompt for it are each the subject of a lesson on Claude Academy. Installation is taught in "Installing Claude Code", and the lesson after it is titled "Your first prompt". Anyone searching for these two lessons will find them grouped in the Claude Code 101 course, under the part named "Your first prompt".